The event delegate of a Zoom Video SDK app on Windows has to be in place before the app joins a session. In the startup order shown by the Zoom plugin's "SDK Architecture Pattern" guide, `sdk->joinSession(context)` comes last and `sdk->initialize(initParams)` comes just before it. Ahead of both is the registration of `MyDelegate`, the app's subclass of `IZoomVideoSDKDelegate`:

```cpp
// Register delegate BEFORE joining
sdk->addListener(new MyDelegate());
```

The method that performs this registration is `addListener`.